**Q: Does the bio-research plugin's Optimization Function Selection skill score every research project on one universal impact metric? I assumed that was the point.**

No, it argues for the opposite. This skill, part of the scientific-problem-selection material in Anthropic's knowledge-work-plugins repository, has the core principle "Pick the right optimization function." That means different types of projects should be evaluated by different metrics.

The skill's key insight is that "value is in the eye of a belief system." It concludes that the value creation framework, meaning the criteria by which the project's worth is judged, must be explicitly stated and led with.